On a community-forum product that uses the Claude API, a developer's report generator writes "Anthropic viewed this content because…" in front of every reason it finds. For some records the sentence is inaccurate, since they describe content being kept.

Access Transparency, which reports on the Compliance API Activity Feed, has two `reason_code` values that describe preserved content:

| Code | Meaning |
| --- | --- |
| `policy_violation_investigation` | Content was preserved during a Trust and Safety policy-violation investigation |
| `csae_report` | Content was preserved as evidence for a child safety (CSAE) report |

Preservation means Anthropic retains specific content beyond the standard retention window, which happens in rare cases and is logged as a `cmek_preserve` event. For these two codes the generator should say "preserved." The wording "viewed" fits the other two codes, `safety_review` and `incident_response`.